Seating chart, menu card and timeline: a wedding-planning assistant gets all three file saves from Claude Opus 5.6 in a single turn. The app rejects one for a bad path, and the developer's draft code drops that call and sends a separate message for each of the others.

Both habits need changing. In a manual Claude API tool loop, every `tool_use` block in a turn whose `stop_reason` is `tool_use` gets a `tool_result` carrying its ID, and rejected calls add `"is_error": True`. The results travel together in one user message, after the assistant turn:

```python
# accepted call
tool_results.append({"type": "tool_result", "tool_use_id": block.id,
                     "content": run_tool(block.name, {**args, "path": str(target)})})
# rejected call
tool_results.append({"type": "tool_result", "tool_use_id": block.id, "is_error": True,
                     "content": "path escapes the project root"})

# once, after every block is handled
messages.append({"role": "assistant", "content": response.content})
messages.append({"role": "user", "content": tool_results})
```

In this Python code, `run_tool` is the app's own function and `target` is the resolved path.